**Mixpanel is already our team's daily tool. Does it do anything with Claude telemetry?**

Yes. Mixpanel is one of Anthropic's partner platforms for OpenTelemetry (OTel) tracing: you send Claude OTel traces to it, and they are tied to your users. These traces record Messages API requests, tool uses and Managed Agents sessions, and they come from the Claude API, the Anthropic SDK, or both.

Like other destinations, Mixpanel receives them through the OpenTelemetry Protocol (OTLP). By default the spans, meaning the individual steps in each trace, hold metadata only, such as identifiers, timing, status and token counts. Model prompts and responses appear only when you switch the content mode to Full content.